**Q: What does a theme file in a Claude Code plugin actually look like? I only want to change a couple of colors on the dark look.**

A short file does it. Give it a `name`, choose a preset with `base`, and list your color changes under `overrides`. Here is `themes/dracula.json`:

```json
{
  "name": "Dracula",
  "base": "dark",
  "overrides": {
    "claude": "#bd93f9",
    "error": "#ff5555"
  }
}
```

This theme builds on the dark preset and recolors two things: `claude` sets the prompt accent to `#bd93f9`, and `error` sets error text to `#ff5555`. After the plugin loads, users pick it in `/theme`, where it's listed as Dracula because the picker uses the file's `name`.